`enumerate` inside a list comprehension is a Python pattern for turning many inputs into one Claude Message Batch. Each pass yields an index and an item. The index forms the `custom_id`, such as `classify-0`, and the item goes into the prompt. The finished list of `Request` objects is passed to `client.messages.batches.create(requests=requests)` in the Anthropic Python SDK.

```python
from anthropic.types.message_create_params import MessageCreateParamsNonStreaming
from anthropic.types.messages.batch_create_params import Request

requests = [
    Request(
        custom_id=f"classify-{i}",
        params=MessageCreateParamsNonStreaming(
            model="claude-haiku-5-5",
            max_tokens=1024,
            messages=[{
                "role": "user",
                "content": f"Classify as positive/negative/neutral (one word): {text}"
            }]
        )
    )
    for i, text in enumerate(items)
]
batch = client.messages.batches.create(requests=requests)
```